**Preallocating an array for `ubinary` output from Voyage AI. For a 2048-dimension embedding, is the row width 2048?**

Make it 256. With `output_dtype="ubinary"` or `output_dtype="binary"`, the returned list of integers is 1/8 as long as the embedding's actual dimension. Binary quantization reduces each embedding value to a single bit, and every 8-bit integer in the list packs eight of those bits. So 2048 dimensions arrive as 256 integers, 1024 dimensions as 128, and 256 dimensions as 32.

The integers are unsigned (`uint8`) for `ubinary` and signed (`int8`) for `binary`, and the length rule is identical for both. These data types are available only on Voyage AI models that support them, so confirm support for your model first.